**Bootstrapping a cursor, then reporting changes: an MCP Events check function in Python**

A call that arrives without a cursor has no position to read from, so an MCP (Model Context Protocol) event check function answers it with the upstream's current position and an empty event list. Calls that carry a cursor fetch upstream history from that point, filter by the subscription's arguments, and hand back the matches plus the updated position. SEP-3415 (Events Extension, 2026-10-05) illustrates both branches in non-normative Python, each returning an `EventResult` from `check_email`, a function registered with `@server.event`.

```python
@server.event(
    name="email.received",
    description="New email arrives",
    input_schema={ ... },
    payload_schema={ ... },
)
async def check_email(context, arguments, cursor):
    if cursor is None:
        # Bootstrap: return current position, no events
        current = await gmail.history().get_current_id()
        return EventResult(events=[], cursor=current)

    history = await gmail.history().list(startHistoryId=cursor)
    events = []
    for msg in history.messages:
        if matches_arguments(arguments, msg):
            data = {"messageId": msg.id, "from": msg.sender, ...}
            if arguments.get("redact_pii"):
                data = redact(data)
            events.append(Event(name="email.received", eventId=msg.id, data=data))
    return EventResult(events=events, cursor=history.historyId)
```